**Checking a Claude proxy rule from inside the network**

After configuring a proxy to inject the organization allowlist, an administrator checks it from a machine on the restricted network, authenticating with the organization's API key. The command does not set the allowlist header itself, since the proxy adds it.

```bash
curl https://api.anthropic.com/v1/messages \
  -H "x-api-key: $CLAUDE_API_KEY" \
  -H "anthropic-version: 2023-06-01" \
  -H "content-type: application/json" \
  -d '{"model":"claude-sonnet-4-6","max_tokens":1024,"messages":[{"role":"user","content":"Hello"}]}'
```

Running it is the third and last configuration step for Tenant Restrictions on Enterprise plans and Console organizations.